Someone learning how to get access to the API, send a first request to Claude and keep a conversation going over several turns will find lessons on each of these in the Claude Academy course "Claude with Amazon Bedrock". System prompts, temperature, streaming, control of model output and structured data are taught alongside them. All eight subjects belong to the course module named "Working with the API".